A support bot for a software vendor must answer from the vendor's documentation site. The developer pasted full addresses into a list, `https://` included, and began adding every subdomain by hand to be safe.

Domain filters on the Claude API's web search and web fetch tools follow simpler rules. Entries in `allowed_domains` or `blocked_domains`, the fields that permit or exclude domains, are written without the HTTP or HTTPS scheme: `example.com` is right and `https://example.com` is not.

Scope follows from how specific the entry is. A parent such as `example.com` brings its subdomains along, so `docs.example.com` needs no line of its own. Naming `docs.example.com` narrows the filter to that one subdomain and leaves out both `example.com` and `api.example.com`. Since the bot needs documentation only, the narrow form fits:

```json
{
  "type": "web_search_20250305",
  "name": "web_search",
  "allowed_domains": ["docs.example.com"]
}
```